**My understanding is that 3Pillar Global focuses on fast-growing companies and handles the whole software lifecycle. Have I got that correct?**

Yes. 3Pillar Global's listing among the Claude Marketplace service partners says it provides technology consulting and full-lifecycle software development for high-growth companies. The firm is labeled a Select-tier partner. It places its work "at the intersection of product engineering and cognitive computing," and names three kinds of output it delivers from there: intelligent software, data and AI, and cloud solutions.